Two spot checks at a piano-tuning booking service both paused, timed out, and returned different exit codes, and the developer wants to know why. Both used `axt-verify events FILE`, which verifies held events against the Access Transparency transparency log (beta). The difference is checkpoint coverage, a checkpoint being the log's signed commitment to its entries so far. If the latest checkpoint already covered the event's index when the check began and no inclusion proof is served before the wait ends, the exit status is `1`, a security finding. If no published checkpoint covered the index during the wait, which lasts up to a minute, the status is `3`, and the check should be repeated later. An event still reported as not yet covered on two runs at least a day apart is escalated like status `1`.